**Clearing old logs with `rm -rf logs/*/*` got flagged in Claude Code. It's a relative path inside my project, so what's the concern?**

Claude Code can't determine ahead of time which directories that pattern will reach. Because of that uncertainty, it treats some `rm` and `rmdir` targets ending in `/*` or `/*/` as critical paths, the category that also covers protected directories like the root and your home directory. These commands are examples:

```bash
rm -rf logs/*/*
rm -rf logs/*/
cd logs && rm -rf a/*
```

The rule covers some targets with those endings, not every one of them. What happens to a flagged command depends on your session's permission mode, and an allow rule won't approve it.